**An `anthropic_access` event turned up this afternoon, but its `accessed_at` says yesterday morning. Is our export job falling behind?**

Probably not, because a gap of that size is within the normal delivery time. Access Transparency, the record of human access to your data by Anthropic personnel, sends `anthropic_access` events (a human view) and `cmek_preserve` events (content preserved) to your Compliance API feed within 2 business days of the action they describe. The `accessed_at` value marks the action itself, so it can be as much as 2 business days older than the moment the event becomes visible to you. Anthropic advises against treating this feed as a real-time alerting channel, so don't design anything that assumes an event arrives as the access happens.